Diego, a technical writer on a documentation team, has three chores in VS Code: write down project guidance for Claude, change the style of its output, and adjust whether one of the team's skills is visible. He has been hunting through folders to find where each of these lives.

All three start from the command menu of the Claude Code VS Code extension, which opens when he types `/` in the prompt box:

- **Instructions** opens or creates the CLAUDE.md files that Claude reads. It needs extension v2.1.274 or later.
- **Output styles** picks an output style on v2.1.257 or later, and builds a custom one on v2.1.261 or later.
- `/skills` changes a skill's visibility. It needs v2.1.280 or later.

With extension v2.1.280 or later, Diego meets the minimum version for every one of these tasks.